**"Backward compatible", but what does that cover?**

*People say leaving `code_execution_20250522` is backward compatible and also say to review my code. Those sound contradictory. Which is it?*

Both hold, because they describe different layers. The compatibility promise concerns execution: after you upgrade Claude's code execution tool from the legacy Python-only `code_execution_20250522` to `code_execution_20250825` or later, all existing Python code execution continues to work exactly as before, and Python-only workflows need no changes.

The review concerns how your application reads the response. The block types differ: `code_execution_result` is no longer sent, and `bash_code_execution_result` and `text_editor_code_execution_*_result` appear instead. So a workflow in which Claude summarizes a dataset with Python carries over untouched, while a function that inspects result blocks by type is the part to re-examine.